**`limit`: range, default and an example**

`limit` caps how many matching tools come back from one call to the Claude API's tool search tool, which is available on Claude 4.5 and later models. It is optional, lives in the call's `input`, and accepts integers from 1 to 10,000. When it is absent, the cap is 5. The regex search below returns 10 tools at most:

```json
{
  "type": "server_tool_use",
  "id": "srvtoolu_01ABC123",
  "name": "tool_search_tool_regex",
  "input": { "pattern": "weather", "limit": 10 }
}
```